**Q: Is there some app registration field or request parameter for telling Anthropic which product is calling its usage and cost endpoints?**

The mechanism is the ordinary HTTP User-Agent header. Anyone building an integration on the Usage and Cost Analytics API (beta) should set it, because it helps Anthropic understand usage patterns. The form is the app name, a slash, the version, and then a URL in parentheses:

```text
User-Agent: YourApp/1.0.0 (https://yourapp.com)
```

Replace the name, version and URL with your own, and send the header on calls to `GET /v1/organizations/analytics/usage` and `GET /v1/organizations/analytics/cost`. It goes alongside your credential and the two headers that every request needs, `anthropic-beta: analytics-usage-cost-2026-08-24` and `anthropic-version`.